# Code review: a Claude Code launch script for Microsoft Foundry

The script under review starts Claude Code on a Foundry deployment named `team-prod`, which runs Sonnet 5.5. Its author wants automatic model fallback, in which a request flagged by a safety classifier re-runs on another model. Values in angle brackets are placeholders.

```bash
export ANTHROPIC_DEFAULT_SONNET_MODEL="<Sonnet 5.5 model ID>"
claude --model team-prod
```

**The Opus variable is missing.** Fallback on Microsoft Foundry, Amazon Bedrock, and Google Cloud's Agent Platform starts with `ANTHROPIC_DEFAULT_OPUS_MODEL`, set to an Opus model ID. Sonnet and Fable sessions need it too, and requests that fall back to Opus run on that version.

**Claude Code doesn't recognize `team-prod`.** Map the Sonnet 5.5 ID to that name in the `modelOverrides` setting, then follow the Sonnet step. Left unmapped, the deployment gets the same fallback models as a Fable model on Claude Code v2.1.312 or later.

**The Sonnet variable names the session's own model.** For Sonnet 5.5 or later, the session starts with the full model ID, and `ANTHROPIC_DEFAULT_SONNET_MODEL` holds another Sonnet model's ID for flagged requests. An Opus 5 or later session follows the same pattern with a different Opus in the Opus variable, while a Fable session sets `ANTHROPIC_DEFAULT_FABLE_MODEL` to its Fable ID.

**Window size matters.** Sonnet 5.5 and later default to the 1M context window on these providers, as do Fable models and Opus 5 and later. A fallback needs a window at least that large, so pin models that also default to 1M, with IDs that Claude Code can match.

```bash
export ANTHROPIC_DEFAULT_OPUS_MODEL="<Opus 4.8 model ID>"
export ANTHROPIC_DEFAULT_SONNET_MODEL="<Sonnet 5 model ID>"
claude --model "<full Sonnet 5.5 model ID>"
```